**`/compact`, `/context`, and `/clear` in Claude Code cloud sessions**

`/compact`, `/context`, and `/clear` all work in a Claude Code cloud session that is outside a project's threads (a project has Claude start and track many cloud sessions for one body of work). `/compact` summarizes the conversation to free up context, and it accepts optional focus instructions:

```
/compact keep the test output
```

`/context` shows what is currently in the context window. `/clear` starts a fresh conversation with empty context while staying in the same cloud session.